After moving a chess-coaching app from Claude Opus 4.8 to Claude Opus 5 (`claude-opus-5`), the developer sees 400 errors, but only on deep game analysis. Those requests use the top setting for how hard the model works and also send this:

```
thinking: {"type": "disabled"}
```

Claude Opus 5, launched on July 24, 2026, allows disabling thinking only at effort `high` or below. Combining it with effort `xhigh` or `max` returns a 400 error, a breaking change from Claude Opus 4.8.

Effort is the primary control for steering Claude Opus 5, which supports `low`, `medium`, `high`, `xhigh`, and `max`, with `max` meant for capability-critical work. For deep analysis, the developer keeps `max` and removes the line, since thinking is on by default. Requests that must run without thinking drop to `high` or lower.